`async_tools` is passed when a session is created in Claude Managed Agents (beta). Its effect is that slow tool calls stop holding up the agent. While such a call runs, the agent continues its work and can reply to messages. The setting also shapes what the client does: it answers each tool call at the moment that call's event arrives.